**`create` on `secrets`: cma-dispatcher's only Secrets verb**

`create` is the single verb that Anthropic's `cma-dispatcher` holds on Kubernetes `secrets`, and it needs that verb on the direct path (`-claim-mode direct`). There the dispatcher stores a fresh nonce for each sandbox in a Secret, and the CMA session's pod presents that nonce to prove its identity. The dispatcher writes each nonce Secret once and can never read, change or delete one afterwards.